Before creating directory groups for a university department's Anthropic tools, an administrator named Wen drafts a list with one group per permission level. He needs the actual role names, which differ by product and plan.

For Claude, the Team plan has three roles: Owner, Admin and User. Enterprise plans, both seat-based and usage-based, have those three plus a fourth role, Custom.

Claude Console has its own set of six: Admin, Developer, Limited Developer, Billing, Claude Code User and User. Owner and Custom are not among the Console roles, so Wen cannot reuse one list for both products.

These are the roles to which Identity Provider (IdP) groups are mapped when Enable group mappings is on with Just-in-time (JIT) or SCIM provisioning. Wen creates an IdP group for each role that he actually intends to assign.